Will generating thousands of product descriptions in bulk eat into the rate limits that a live chat feature depends on? Not when the bulk work goes through the Message Batches API, whose usage does not count against Messages API rate limits. The batch job answers to different constraints: a cap on the number of requests awaiting processing and limits based on HTTP requests.